**Why a new hook or `env` variable hasn't applied yet**

An administrator pushes a hook or an `env` variable to developers from the server, and it doesn't take effect on one machine. A possible cause is that Claude Code has asked the developer for approval and is holding the change until it gets an answer. Certain kinds of sessions skip the question and apply the change directly. This behavior belongs to Claude Code's server-managed settings, where such changes fall into the category of changes that need approval.